`kubectl wait --for=delete pod` guards the uninstall when a Helm-installed Claude Enterprise MCP tunnel stack is stopped. After the deployment is scaled to zero, it waits up to 330 seconds for the gateway pods to be deleted, and `helm uninstall` follows only once they are gone.

```bash
kubectl -n mcp-tunnel scale deployment/mcp-tunnel --replicas=0
kubectl -n mcp-tunnel wait --for=delete pod --timeout=330s \
  -l app.kubernetes.io/instance=mcp-tunnel,app.kubernetes.io/component=gateway &&
  helm uninstall mcp-tunnel -n mcp-tunnel
```

Should the wait time out, run `kubectl -n mcp-tunnel get pods` and look for a stuck pod before repeating the commands. An install with another name uses it in place of `mcp-tunnel`.